Regulatory and ethical matters are split between two places in a protocol built on FDA-Clinical-Protocol-Template.md, from Anthropic's anthropics/healthcare clinical-trial-protocol skill. Guiding ethical principles go at the start, in the Statement of Compliance. A description of regulatory and ethical considerations, together with the context for conducting the trial, goes under subsection 10.1, Regulatory, Ethical, and Study Oversight Considerations, which is part of Section 10, Supporting Documentation and Operational Considerations.